# Self-Test: Getting Started with Prompt Engineering for Claude

Answer each question before reading the solution. Prompt engineering here means revising a prompt so that Claude's output better meets a goal, and an eval is an empirical test of output against that goal.

**1. Put these in order for a Claude invoice-categorization feature: (a) improve the prompt, (b) state what a correct categorization is, (c) obtain a first draft prompt, (d) build a way to test outputs.**

Items (b), (d) and (c) all come before (a). Anthropic's prompt engineering guide assumes clearly defined success criteria, empirical tests against those criteria, and a draft worth improving. Refinement starts once all three exist.

**2. The criteria and tests are ready, but nobody has written a prompt. What can produce one?**

The metaprompt recipe from the Claude Cookbook generates a first draft. It is a prompt generator notebook at `misc/metaprompt.ipynb` in the `anthropics/claude-cookbooks` repository, and Anthropic links to it through Google Colab.

**3. True or false: a red result in an eval suite means the prompt needs rewriting.**

False. Anthropic's guide concentrates on success criteria that prompting is able to control. Some criteria, and some failing evals, have a better solution than a new prompt, so the first step is to ask whether wording can affect the result at all.

**4. A colleague prefers hands-on practice and wants the lighter of Anthropic's two interactive tutorials. Which one fits?**

The Google Sheets prompting tutorial fits. It is a lighter-weight version of the prompt engineering tutorial delivered as an interactive spreadsheet, at https://docs.google.com/spreadsheets/d/19jzLgRruG9kjUQNKtCg1ZjdD6l6weA6qRXG5zLIAhC8.